During a code review, Fatima notices that a teammate's design shows Claude contacting the tool-providing program directly, and nobody has written code to run the tool. She points out how responsibilities are divided in an application that uses the Model Context Protocol (MCP) with Claude. Claude's part is the decision: having received the user's query and the available tools, it decides that it needs a tool and specifies which one. The execution is then up to the application's server, which asks its MCP client to run the tool that Claude specified. The MCP client, the server's bridge to tool providers, sends a CallToolRequest to the MCP server that provides the tool. The missing step in the teammate's code is that hand-off from Claude's decision to the MCP client.